Anyone forking Anthropic's Long-Horizon Coding Agent demo for a new deployment can work from a checklist of the problems hit when the project was set up from scratch in a fresh AWS account and GitHub repository. To keep the notes generalizable, every account number, resource ID and repo name was swapped for a placeholder, for example `<REGION>` or `<ROLE_NAME>`. That checklist is `LEARNINGS.md` in anthropics/riv2025-long-horizon-coding-agent-demo. Readers should know that the project was made for AWS re:Invent 2025, has since been archived, and receives no maintenance.